`extraKnownMarketplaces` makes Claude Code register a plugin marketplace, but registration alone does not settle whether plugins from it get installed. Plugins are turned on through a separate key, `enabledPlugins`, which maps `plugin-name@marketplace-name` to a Boolean. For a plugin named there, installation depends on two things: the plugin's source and which settings file enables it. Enabling a plugin in project settings, for example, turns it on for everyone in the repository without installing it, so each user installs it.